**Opsera DevSecOps: an overview**

Opsera DevSecOps is a plugin listed in the Claude plugin marketplace on claude.com. DevSecOps is the practice of building security checks into software development and operations work. The plugin's listing describes it as an AI-powered DevSecOps agent that analyzes a codebase for three kinds of problem: security vulnerabilities, architectural risks and compliance gaps.

The plugin depends on an outside service. It connects to Opsera's cloud platform via MCP, the Model Context Protocol, through which AI applications reach external tools. Using it requires an Opsera account, and a free trial is available.

Four core analysis tools make up the plugin:

1. Architecture analysis
2. Security scanning
3. Compliance auditing
4. SQL security

According to the listing, each of the four produces detailed findings that carry severity ratings and come with actionable remediation steps. A severity rating indicates how serious a finding is, and a remediation step says what to do about it.

Since the plugin both analyzes code and connects to a cloud platform, the question of what gets sent is a natural one. The listing answers it with two statements: no source code is transmitted, and only anonymous usage metadata is reported to the Opsera analytics dashboard. These statements are the listing's own account of how the plugin handles data.